**Reading the response of Get Token Usage By Dimension**

The Claude API reports an organization's token usage through `GET /v1/organizations/analytics/usage`, named Get Token Usage By Dimension. The endpoint is in beta, needs an API key with the `read:analytics` scope or an Admin API key, and returns a 400 error to organizations with HIPAA readiness enabled. It has two request headers: `anthropic-beta`, which takes an array of beta values, and `anthropic-version`, an optional string.

A dimension is an attribute by which usage is broken out, requested with `group_by[]`. The response's `data` array holds `BetaAnalyticsUsageItem` rows, arranged by `order_by` and `order`. Every combination of the requested dimensions that has usage in the range gets one row, and setting `time_bucket_width` splits those rows further by time bucket. A request with neither setting gets a single row.

Dimension values sit in each row's `group` object, and a field there is populated only if its dimension was requested. This request fills `group.model`:

```
GET /v1/organizations/analytics/usage?starting_at=2026-03-01T00:00:00Z&group_by[]=model
```

The value is a model name such as `claude-opus-5-5`, written in the form that the `models[]` filter accepts. Rows whose usage isn't attributed to a specific model, such as code execution or some flat fees, can show null.

Each row also carries `ending_at`, the exclusive end of its period as an RFC 3339 UTC timestamp. On a bucketed report, that is where the row's bucket ends. An unbucketed report covers whole hours, so the value is the requested `ending_at` rounded down to the hour. When the request omits `ending_at`, as above, the earlier of now and `starting_at` plus 31 days is used, with the same rounding.